**Our code treats every `404` from Set Up Slack Channel as "Slack channel missing" and alerts the workspace admin. Is that right?**

Not for every `404`. Look at `error.details.error_code` first. With `slack_channel_set_up_environment_not_found`, the thing that the Claude Tag API (beta, Claude Enterprise only) couldn't find is the environment named in your settings. The message is:

```text
settings.environment_id: names no environment the organization can use
```

The new channel stays set up, with nothing stored. Correct the environment setting, and then change the channel's settings or send the setup request again. A setup `404` with no error code is the case for checking Slack conditions, such as whether the channel is archived or visible to Claude's Slack app.